Independent bookstores connect a newsletter-drafting service in the morning, and by lunch the credential saved for each shop no longer works. The developer's stopgap is an email that asks owners to click approve once more.

The service uses Linked billing, in beta on Claude Platform, so that each shop pays for its own Claude usage. A connection gives the app an access token for that customer, and the token expires within 1 hour. A refresh token replaces the email: it gets new access tokens without asking the customer again.

In the Claude Console, he opens the app's **Permissions** tab and turns on **Offline access**. Then he asks for both scopes when he sends a shop to approve:

```
billing:attribution offline_access
```

Shops that linked earlier must approve one more time to give him a refresh token. He doesn't unlink them first.